**Doing an audit before we commit. Our app relies on Agent Skills, and finance pulls numbers from the Usage and Cost API. Do both carry over to the Google-operated Claude offering?**

They don't. On Claude Models on Google Cloud (Google managed), which Google runs within Agent Platform, Agent Skills are unsupported, and so are two other pieces of agent infrastructure: the MCP connector and programmatic tool calling. Claude Managed Agents isn't offered either.

The Usage and Cost API is one of five API endpoints that this offering lacks. The full list for your audit:

- Message Batches API
- Models API
- Admin API
- Compliance API
- Usage and Cost API

The Messages API is supported, as are tool use, prompt caching, thinking, citations, and structured outputs.